**No declared data types**

A value extracted from a clinical note can come back as a string, a number or null, depending on what the note itself stated, without anyone declaring a data type in advance. That is how the schema works in clinical-note-extract, a skill in Anthropic's anthropics/healthcare repository: it omits a `type` enum and lets the description direct the search. The whole contract for a variable is a required `desc` plus an optional `finding` and an optional `check`. The entry below leaves out `check`:

```json
"home_oxygen": { "desc": "is the patient on home O2", "finding": true }
```